**Q: My app already has `crc:read:apiconnector:admin`. That should be the scope for fetching the connector's private key too, right?**

No, the private key is listed under scopes of its own. According to the granular scopes reference in the Zoom plugin from Anthropic's knowledge-work-plugins repository, `crc:read:apiconnector:admin` goes with "Get an API Connector" in Zoom's Conference Room Connector (CRC) API. The endpoint "Get an API Connector's private key" uses `crc:read:apiconnector_private_key:admin` or `crc:read:apiconnector_private_key:master`. Changing the key is separate again: "Update an API Connector's private key" uses `crc:update:apiconnector_private_key:admin` or `crc:update:apiconnector_private_key:master`, distinct from the `crc:update:apiconnector` scopes that update the connector itself.